Resending the request is the right response to one of the ways that removing a Slack channel from Claude Tag can fail. The API sometimes can't read the settings that tell it whether Claude is on, and when that happens the channel is left in place. The status code for this failure is `503`, unlike the other refusals of a removal, which return `400`. This applies to the Claude Tag API beta for Claude Enterprise organizations.